With nothing configured, a Model Context Protocol (MCP) tool reached through the Claude Messages API's MCP connector (beta) falls back to system defaults: `enabled` is `true` and `defer_loading` is `false`. Those values are the weakest layer. A setting in the toolset's `default_config`, which covers all tools in the set, replaces the system default. A setting written for one specific tool under `configs` replaces both. These three layers, with `configs` on top and system defaults at the bottom, form the merge precedence of an `mcp_toolset`.